**Q: Is there a one-line rule of thumb for which Claude model is "right" for a given task?**

Pick the cheapest model whose output you would actually ship. That rule gives different answers for different tasks. For a two-sentence definition, Claude Haiku 4.5, the lowest-cost tier, is plenty. For drafting a regulatory response, the same comparison would probably end on Claude Opus 5, which suits deep reasoning and nuanced writing but costs more and runs slower.

The way you find out has the same shape each time. Send the same inputs through the Claude API to Haiku 4.5, Claude Sonnet 5 and Opus 5 in that order, judge the output against your standard, and stop at the first model that meets it.